After a system migration, an analytics engineer at an insurance broker finds that the same client shows up under an old number in some tables and a long random string in others. He wants Claude to know which one to join on.

One of the core questions in the data-context-extractor skill, part of Anthropic's Data Analyst plugin, covers primary identifiers. The skill has Claude ask: "What's the main identifier for a [customer/user/account]? Are there multiple IDs for the same entity?" Claude is told to listen for three distinctions in the answer: primary keys vs business keys, UUID vs integer IDs, and legacy ID systems. The engineer's case touches two of them, since the old numbers are integer IDs from a legacy system and the new strings are UUIDs. The question comes in Bootstrap Mode's Core Questions phase, after schema discovery.